A program manager at a research institute wants one page showing everything a proposed study takes for granted and how shaky each item is.

Page 1 of the Risk Assessment Document from the risk assessment skill in Anthropic's Bio-Research plugin does this with an Assumption Analysis Table:

| Assumption | Type | Risk | Time | Notes |
|---|---|---|---|---|
| [Assumption 1] | Bio/Tech | 1-5 | X mo | [Rationale for score] |

Type is Bio for biological reality or Tech for technical capability. Risk runs from 1 (very likely) to 5 (very unlikely). Time is the time to test, in months.

A Risk Profile Summary follows. It gives the total assumptions, the high-risk (4-5) assumptions, the late high-risk assumptions (>18 months), the critical path, meaning the chain of dependent assumptions, and an overall Green/Yellow/Red light assessment with an explanation.